**Q: Does Claude Haiku 4.5 need the newest flagship as its advisor, or can I point it at an older Opus like 4.6?**

Claude Opus 4.6 works. In the beta advisor tool, the executor (the top-level `model`) and the advisor (the `model` in the tool definition) must form a valid pair. A Claude Haiku 4.5 executor accepts these from the Mythos, Fable and Opus families:

- Mythos: `claude-mythos-5-2`, `claude-mythos-5-1`, `claude-mythos-5`
- Fable: `claude-fable-5-2`, `claude-fable-5-1`, `claude-fable-5`
- Opus: `claude-opus-5-6`, `claude-opus-5-5`, `claude-opus-5`, `claude-opus-4-8`, `claude-opus-4-7`, `claude-opus-4-6`

An unsupported pair returns a `400 invalid_request_error` that names it. Claude Opus 5.6 is a Covered Model, so it needs 30-day data retention unless your organization qualifies for zero data retention with it. Claude Platform on AWS lists no Mythos models for the advisor.